Out of habit, a junior associate counsel named Ravi reaches for the banner that tops his internal memos and is about to paste it on a notice going to a dozen employees asking them to keep their records.

The `legal-hold` skill in the `litigation-legal` plugin of Anthropic's anthropics/claude-for-legal repository says not to. It treats a legal hold notice as an external deliverable, because it is sent to custodians, the people who hold the material. This header stays off the outgoing notice:

```
PRIVILEGED & CONFIDENTIAL — ATTORNEY WORK PRODUCT — PREPARED AT THE DIRECTION OF COUNSEL
```

The notice instead carries the attorney-client marking in the template. In the skill's default template that line is:

```
[PRIVILEGED & CONFIDENTIAL — ATTORNEY-CLIENT COMMUNICATION]
```

The skill adds that the correct marking should be confirmed for the jurisdiction and the matter, so Ravi checks that before the notice goes out.